**Tool search in an agent with 60 tools**

Tool search changes which tool definitions Claude reads. Consider an AI agent that investigates failing payments in an online store and has 60 tools, including tools for GitHub and Slack. With tool search, Claude looks up the GitHub tools only when it needs to open an issue about the bug, and only the definitions of those tools are added to what Claude reads. Without tool search, every request carries all 60 definitions, although most requests need just 2 or 3 of the tools.